The nonprofit data-handling and AI use policy tutorial on Claude Academy is addressed to the admin in charge of the organization's Claude settings, on a Team or Enterprise plan. That person needs to hold the Owner or Primary Owner role. Roles are shown under Organization settings > Members. Anyone who finds the role Admin listed there should pair up with an Owner for the tutorial.